**Q: I've downloaded the Zoom Video SDK for Linux. What's the very first build step in the session-join example?**

Unpack the SDK and move into it. The Video SDK Linux session-join example in the partner-built Zoom plugin, part of Anthropic's knowledge-work-plugins repository, begins its build by extracting the archive `zoom-video-sdk-linux_x86_64.tar.xz` with `tar` and changing into the directory named `zoom-video-sdk-linux_x86_64`:

```bash
tar -xf zoom-video-sdk-linux_x86_64.tar.xz
cd zoom-video-sdk-linux_x86_64
```

The next steps in the example start from inside that directory: copying the Qt5 libraries into `lib`, creating symlinks for them, and then building the `ZoomVideoSDKBot` executable with CMake.